A text-adventure game keeps long conversations going with Claude as the narrator. The developer estimates remaining room by counting only the visible story text, and long sessions fill up sooner than her estimate predicts.

The missing share can be thinking, the reasoning Claude does before it answers, which the Messages API returns in thinking blocks. Thinking counts against the context window, the space that the conversation has to fit in. Earlier thinking blocks stay in the conversation and count as input, even though the response leaves out their text by default.

Which earlier thinking blocks are kept depends on the Claude model, so an estimate made for one model may not carry over to another. She should check how her model treats earlier blocks and budget for them. When she needs room back, thinking block clearing frees the space that earlier thinking blocks take up.